**Why 0.983 beats 0.398**

A question about what the software engineering department did this year is compared with two stored text chunks. The software engineering chunk scores 0.983 and the medical research chunk scores 0.398 in cosine similarity, a measure on which higher means more alike, so the vector database returns the software engineering text. The question's normalized embedding, [0.112, 0.993], is low on the medical number and high on the software number. These figures come from an imaginary two-number embedding model in the retrieval-augmented generation (RAG) walkthrough of Claude Academy's "Building with the Claude API" course.